Marisol runs operations at a small logistics firm. She has heard that Claude can take on whole pieces of office work, and she wants something practical to read before her team tries it. Her question is whether Anthropic has written a starting point for people in her position.

It has. On June 5, 2026, Anthropic published "The Claude Cowork product guide," a practical guide to getting started with Claude Cowork, its knowledge work agent. Anthropic says the guide shares the workflows, habits and plugins that turn ideas into polished deliverables. It fits Marisol's situation because it is aimed at first steps: it covers setup, what to try first, seven common workflows, and how to use plugins for specific kinds of knowledge work. She can read it first and then begin in the Claude desktop app, where Claude Cowork runs.